Consider extracting entries from server logs with Claude, where each entry has a moment, a machine name, a network address and a request identifier. Those map to the string formats `date-time`, `hostname`, `ipv4` or `ipv6`, and `uuid`. A calendar day uses `date`, a clock reading uses `time`, an elapsed span uses `duration`, a link uses `uri` and a mailbox uses `email`. These ten are the string formats supported by structured outputs, the Claude API's way of holding output to a JSON schema.